The Convertfile plugin, which converts pictures, sounds and text files, carries the Verified developer tier in the Claude marketplace. In that marketplace, Verified plugins come from developers whose identity Anthropic has verified. For Convertfile, the developer in question is the one listed as "system operator".